**Tool images stopped showing up after we turned on tool result clearing. Coincidence?**

Probably not, as that setting is a known cause. The MCP connector (beta) on the Claude Messages API can leave out images from Model Context Protocol (MCP) tools, even with `mcp-client-2026-11-21`, because of request or account settings such as these:

- The request turns on tool result clearing.
- A fallback model has taken over before the tool returns the image.
- A tool or MCP server in the request is one that the API recognizes as a health or finance service.
- The organization or workspace uses customer-managed encryption keys, Access Transparency, or zero data retention.

In these cases the API can omit images, which is weaker than always omitting them. You and Claude both receive a `text` block where the image would have been.